**What exit code `1` means from an @claude plugin script**

An exit code of `1` from a plugin helper signals that a request or API error occurred, and the error message is found on stderr. Success is reported as `0`. Every such helper also has to be marked executable with `chmod +x` and written in POSIX `sh` or `bash`, with `curl` and `jq` as the only permitted dependencies. These conventions are required of scripts in the GitHub repository anthropics/claude-tag-plugins, whose plugins connect @claude to SaaS services.